**`ContentBlockParamUnion{OfSearchResult: ...}` as a message argument**

`anthropic.ContentBlockParamUnion{OfSearchResult: ...}` is the form in which a Claude API search result enters a user message in the Anthropic Go SDK. The `OfSearchResult` variant takes a pointer to an `anthropic.SearchResultBlockParam`, the struct describing a retrieved passage. The resulting union value is passed to `anthropic.NewUserMessage`, where it can share the message with other blocks such as one from `anthropic.NewTextBlock`.

```go
hit := anthropic.SearchResultBlockParam{
    Source:  "https://docs.example.com/export",
    Title:   "Exporting",
    Content: []anthropic.TextBlockParam{{Text: "Exports are saved as CSV files."}},
}
msg := anthropic.NewUserMessage(
    anthropic.ContentBlockParamUnion{OfSearchResult: &hit},
    anthropic.NewTextBlock("What format do exports use?"),
)
```